Within 28 days prior to enrollment is the example screening window given in the clinical trial protocol template of the clinical-trial-protocol skill in Anthropic's anthropics/healthcare repository. The figure illustrates a requirement rather than fixing a rule: each protocol names its own pre-enrollment time frame for screening. Alongside that window, the writer lays out the order of screening events, the points where eligibility is decided, the way any separate screening protocol finds participants, and special conditions to meet at enrollment and/or first administration of the study intervention. These instructions sit in Section 8.2, Safety and Other Assessments.